**What Claude can and can't do in an incognito chat**

Incognito chats in Claude Desktop on third-party platforms (3P) are chats kept out of the user's history and search, offered in version 20.10192.0 or later when `incognitoChatsEnabled` is `true`. They limit Claude's tools. Claude can read the files that the user attaches. It can't create files or artifacts, can't change them, and can't run code.